Kenji works on a large shared repository and wants his agent's searches confined to the documentation folder so results from the rest of the project stay out. Both search tools in the `agent_toolset_20260401` toolset of Anthropic's beta Managed Agents API support this. The `glob` tool finds paths matching a pattern, and the `grep` tool finds lines matching a regular expression. Each accepts an optional string, `path`, the directory root to search under.

A `glob` input:

```json
{
  "pattern": "**/*.md",
  "path": "docs"
}
```

A `grep` input:

```json
{
  "pattern": "deprecated",
  "path": "docs"
}
```

When `path` is left out, both tools default to the runner's working directory. Supplying `docs` moves the search root to the folder Kenji wants.